A change to the Model Context Protocol (MCP) is proposed through the SEP process and owned by the relevant working group or by Core Maintainers. After acceptance it still has to be implemented in the official SDKs, with reference-implementation timing coordinated with whichever group originated it. Maintainers of the different language SDKs also need a place to compare implementation experience and to send unclear points in the specification back to Core Maintainers. The MCP SDK Working Group fills these downstream roles, and specification authorship stays outside its scope.